A human wrote the entire paper, and AI helped at the revision stage. That division of labor concerns the written text; AI had separate roles in the research itself, where the Claude-powered Anthropic Interviewer ran the interviews and an LLM coded the transcripts into themes. The paper in question is the Anthropic Education Report "How people check Claude's work", published in September 2026 on how Claude Academy participants vet Claude's outputs.